**Delegating everything and paying for it**

Amara, a platform engineer, tells Claude Code to hand nearly every step to a helper. She believes this saves room in the main conversation and yields better answers, but her token usage has climbed with no visible gain in quality.

The helpers are subagents, which Claude delegates work to while the main conversation stays focused. Using them to protect the context window is rarely needed anymore, since running out of context is rarely the problem. Handing the same task to a subagent doesn't make the answer any better either.

Subagents remain useful for parallel work, for keeping noisy output out of the way, and for independent review, though each of those costs extra tokens. Review differs from plain delegation: a fresh reviewer helps because it hasn't seen Amara's reasoning. She now reserves subagents for those three uses.